**Our config has `20251013` on one Agent Skill and a long `skver_` string on another. Is one of them a mistake?** *I inherited this Claude API project last week.*

Both can be right, because the format of `version` follows the Skill's source. Anthropic Skills (`type` of `anthropic`) are versioned by date, as in `20251013`. Custom Skills (`type` of `custom`, uploaded through the Skills API) use a version ID, as in `skver_01AbCdEfGhIjKlMnOpQrStUv`.

To check your config, compare each entry's `type` with its `version`: dates go with `anthropic`, and `skver_` IDs go with `custom`. The value `latest` is accepted by both sources. The field itself is optional in a `container` entry and serves to pin a specific version.